**Measuring how many intents reach design**

Each `intent.md` proto-spec ends up either merged, meaning the product owner accepted it into Stage 2: Design, or rejected through a closed review. Alongside that outcome, a team tallies how many edits an `intent.md` receives once the first `spec.md` for that same change has been committed. In Anthropic's AI-native SDLC playbook, the proportion of files accepted instead of closed is the lagging indicator for capturing intent, and it is called the survival rate.